The footer of `hiring_decision.md`, the sample report in the chief of staff agent example of the anthropics/claude-cookbooks repository, includes a "Data Sources" line that names three files: `hiring_costs.csv`, `burn_rate.csv` and `revenue_forecast.json`. Two are CSV files and one is JSON. The same footer credits the "Chief of Staff Financial Analysis Team" with the analysis of TechStart Inc, a made-up company whose figures are sample data.